Analyzing how visible a brand is across LLMs (large language models) is the stated purpose of one of the plugins that can be added to Claude. That plugin is Peec AI, and its entry appears in the Claude marketplace at claude.com/marketplace/plugins/peec-ai. The description of its purpose comes from the marketplace listing itself, which also offers the link labeled "Add to Claude."